A portfolio analyst expected a long chapter of her trial forecast to come back shorter, yet its length has not changed. She wants to know what could cause a shortened draft to be thrown out.

The condense_part prompt of the Clinical Trial Forecast skill (in Anthropic's repository anthropics/life-sciences) lists four grounds for rejection. A condensed output is rejected if it is not shorter, if it cuts too much, if it drops more than half the figures, or if it does not start with a heading. In each case the part keeps its current length.

Missing the word ceiling is handled differently. An output that is still over the ceiling gets another round, up to three. The prompt states the starting length as `{{n_words}}`, the ceiling as `{{max_words}}` and the minimum number of words to remove as `{{must_cut}}`.